A florist's order-planning tool builds its requests from a config template. To switch one tool option off, the developer blanked its value, which the template renders like this:

```json
"async_tools": null
```

Session creation now fails with a 400. Claude Managed Agents (beta, header `managed-agents-2026-04-01`) doesn't accept `null` for `async_tools`, the field that controls async tools on a session. There are two valid ways to get a session without them. The template can drop the key entirely, or it can state the choice:

```json
"async_tools": {"type": "disabled"}
```

Both lead to the same result, and in both cases the response contains `{"type": "disabled"}`. Code that verifies the setting after creation should compare against that object, even when the request omitted the field.